**A research pipeline that has used up its consults**

A multistep research agent might be allowed eight consultations of a stronger model per conversation. The application tallies those calls on its own side. On reaching eight, it builds the next Messages API request with a `tools` list that no longer contains the `advisor_20260301` entry, the beta advisor tool that lets an executor model ask an advisor model for guidance. Past `advisor_tool_result` blocks do not have to be stripped. If the history also replays thinking blocks, set `prefix_mismatch_behavior` to `"drop_block"`, because the removal can otherwise be rejected with a 400.